**Q: We're trying self-hosted Claude Managed Agents on GKE Autopilot. I assumed `platform: gke` covers all the GKE specifics, DNS included. Right?**

Not for DNS. Two GKE setups need one more line in `cma-values.yaml`, the values file for the `cma-sandboxes` Helm chart. Autopilot clusters use Cloud DNS for GKE, so yours needs this:

```yaml
gke: {dns: cloudDns}
```

A cluster that uses NodeLocal DNSCache needs a different line, which includes an address:

```yaml
gke: {dns: nodeLocalCache, kubeDnsUpstreamIP: <address>}
```

Replace `<address>` with the cluster IP of the `kube-dns-upstream` Service in `kube-system`. This command prints it:

```bash
kubectl -n kube-system get svc kube-dns-upstream -o jsonpath='{.spec.clusterIP}'
```

Add whichever line matches your cluster before you install the chart.